**Q: I've been reading through the legal-builder-hub plugin, and the `disable` skill file is quite short. Where are the full step-by-step procedures kept?**

They are in a separate reference skill called `skill-manager`. In the legal-builder-hub plugin of Anthropic's claude-for-legal repository, `skill-manager` holds the detailed workflows for uninstalling, disabling and re-enabling skills. The `disable` skill, invoked as `/disable [skill name]`, runs the `disable` workflow from `skill-manager` against the skill you name. Its own file summarizes what disabling does and lists the safety rules, and it closes by telling Claude to load `skill-manager` before doing substantive work.